**I've got a 700,000-word archive. A 1M-token context window should swallow that, right?**

Probably not on the current Claude tokenizer, the component that splits text into tokens. On that tokenizer, introduced with Claude Opus 4.7, 1M tokens is roughly 555k words, or about 2.5M Unicode characters. An archive of 700,000 words is well over that estimate. The expectation likely comes from older numbers: models before Claude Opus 4.7 fit about 750k words in 1M tokens. The token count of the window reads the same, but it holds fewer words. Both word figures are approximations, so leave some margin when sizing input, or split the archive across requests.